A regional sales director has thousands of accounts to rank and dreads pulling several departments into weeks of scoring work. He wants to know whether anyone has handled a book that large without such an effort.

One account comes from Travis Bryant, Head of US Mid-Market GTM (go-to-market) at Anthropic, in the article "How an Anthropic sales leader uses Claude Cowork to run a 4,000-account book." Bryant describes using Claude Cowork to score 4,000 accounts overnight. That territory scoring used to take cross-functional teams hundreds of hours. He also uses Claude Cowork for recurring work on the same book: preparing customer briefs and pulling weekly forecasts. The director can read Bryant's walkthrough to see how he approaches all three tasks.